# Refused file types compared: skills and uploaded plugins

Skill scanning in Claude Desktop on third-party (3P) has a model read the text of what users save and look for malicious content. While it is on, certain contents stop the app from saving a skill at all. Claude Desktop 20.10192.0 or later applies a similar list to uploaded plugins.

| Content | Skill | Uploaded plugin (20.10192.0 or later) |
| - | - | - |
| File of an unknown kind that isn't UTF-8 text | Refused | Refused |
| `.zip` file inside the upload | Refused | Refused |
| `.git` folder | Refused | Refused |

**Only for skills, on older versions**

* Before 20.10192.0, a `.so`, `.pyc`, `.pyo`, or `.node` file also prevents the save.
* Before 20.24353.0, so does any other version-control, build, or dependency folder. Examples are `dist`, `node_modules`, and `.venv`.

**Only for plugins**

A plugin is refused when it holds a file that the scan doesn't read and its `plugin.json` names that file as something that Claude Code loads. Hooks are one example.

**Outside the limits**

PNG and JPEG images and PDFs are among the files that a scan skips, and neither the size limits nor the file type limits apply to skipped files.

**After a refusal**

The user sees an explanation in the app. An administrator who gathers scan records in an OpenTelemetry collector gets none for that attempt, because Claude Desktop sends no scan record when it refuses a skill or plugin under these limits.